On Monday morning a sales lead at a software reseller faces four chores. A prospect wants a confidentiality agreement, a client is expecting a quote package, several deals seem stalled at the signature stage, and her director has asked for the full history of one agreement.

Each chore matches an example request in the Claude Marketplace listing for PandaDoc, a connector for creating, sending, signing and tracking documents. The listing says users can ask Claude to prepare an NDA (non-disclosure agreement) from their existing templates, send a proposal to a client, check which contracts are still waiting to be signed, or pull the complete audit trail for any document. With her PandaDoc account connected, she can put all four requests to Claude in one conversation, in her own words, starting with the NDA.